A founder who handles his own sales has a good first sentence about a prospect's recent product usage and no idea what should come after it. The email format in the Common Room plugin's compose-outreach skill places two parts after the opening. First comes the "Value Bridge": 1-2 concrete sentences that connect the prospect's signal, the activity the sender noticed, to something the sender can help with. Then comes the ask, a single, specific, low-friction next step. The skill's formats guide shows both in its example email:

> That usually means teams are running into [common blocker] around this stage. Happy to walk through how [similar company] handled it if useful. 15 minutes this week?

The first two sentences link the usage to an offer of help, and the closing question is the one request the email makes.